**Streaming while Claude uses tools in TypeScript**

*How do I combine streaming and tool calls in the Claude API TypeScript SDK? One `for await` loop seems too simple for a multi-step exchange.*

Use the tool runner, the SDK's beta helper at `client.beta.messages.toolRunner` that runs your tools, and pass `stream: true`. You need two nested loops. The outer one steps through runner iterations, each of which is a message. The inner one handles the stream events of that iteration.

```typescript
const runner = client.beta.messages.toolRunner({
  model: "claude-opus-5-6",
  max_tokens: 64000,
  tools: [getWeather],
  messages: [
    { role: "user", content: "What's the weather in Paris and London?" },
  ],
  stream: true,
});

for await (const messageStream of runner) {
  for await (const event of messageStream) {
    if (
      event.type === "content_block_delta" &&
      event.delta.type === "text_delta"
    ) {
      process.stdout.write(event.delta.text);
    }
  }
}
```

Here `getWeather` stands for your own tool, defined with the SDK's `betaZodTool` helper.